**I'm new to admin work in Claude Enterprise. What do I have to choose to run a smart report, and does Claude read every conversation my team had?**

Three choices set up a smart report: the team, the date range, and the products to include. Claude does not go through everything. It analyzes a sample of that team's transcripts and groups the work it finds into workstreams. Those workstreams are the units the report is organized around, with spend shown for each one. Smart reports, which surface what a team gets done with Claude and what that work costs, became generally available for Claude Enterprise as of Anthropic's October 28, 2026 announcement, with availability varying by configuration.